**Mid-prompt command completion in Claude Code**

Mid-prompt command completion lets Claude Code complete a command name partway through a message. Type `/` after a space, followed by the first letters of the name:

```text
run the tests, then /com
```

Pressing `Tab` on a bare mid-prompt `/` lists every command, both in fullscreen rendering and outside it. Completion fills in the name but does not make the command run. Claude Code runs a command itself only when that command starts your message.